A bakery's order-taking bot sends its Claude API requests with thinking switched off. A saved conversation that still contains thinking blocks starts failing with "The block is bound to a different conversation", the preserved-thinking error seen on models such as `claude-opus-5-5` when content before a thinking block has changed. The message suggests `"drop_block"`.

That suggestion has a side effect here. `prefix_mismatch_behavior: "drop_block"`, sent with the beta header `thinking-binding-controls-2026-08-01`, needs the thinking type `"adaptive"`. Moving from `"disabled"` or `"between_tools"` to `"adaptive"` turns thinking on and adds output tokens.

Manual removal avoids this, and it also serves wherever the setting can't be sent. Delete the named block and every later `thinking` and `redacted_thinking` block, keep the rest, and resend. Histories with `role: "system"` messages or two same-role messages in a row need every such block deleted. The removed blocks stay out for good.